**In-Client OAuth with PKCE (Zoom plugin example)**

In-Client OAuth with PKCE is an example in the `zoom-apps-sdk` skill of the partner-built Zoom plugin, which lives in Anthropic's `knowledge-work-plugins` repository on GitHub. The pattern authorizes a user without sending that user out of the Zoom client, and the example describes it as "Best UX for returning users." PKCE here means that the backend creates a secret code verifier, gives the frontend a challenge hashed from it, and presents the verifier later when it exchanges the authorization code for tokens.